Keyless direct Foundry access is the Claude Office add-in path selected by `gateway_auth_source=entra` together with `azure_resource_name`. The customer's Entra app needs the delegated Azure Cognitive Services permission `user_impersonation`, and the manifest sets:

```
entra_scope=https://cognitiveservices.azure.com/.default
```

Each user must also hold the Cognitive Services User role on the Foundry resource, granted in the Azure Portal through Access control (IAM). According to the claude-for-msft-365-install plugin, this path involves no Expose an API step and no `accessTokenAcceptedVersion` setting.